**I've built the startup JSON service for our Office agents add-in. How does the add-in find it, and can the service tell who is calling?**

That service is the bootstrap endpoint, which direct provider deployments of Office agents (Amazon Bedrock, Google Vertex AI, or a gateway) on Microsoft Office can use to deliver settings such as the custom OpenTelemetry collector. Its URL is configured in one of two places: as `bootstrap_url` in the manifest URL parameters, or through an Entra `extn.bootstrap_url` claim.

It can identify the caller if an Entra ID token was acquired. In that case the add-in passes the token to the bootstrap endpoint as a Bearer authorization header, so your endpoint can authenticate the user before returning per-user configuration. Token acquisition through Nested App Authentication is enabled by `entra_sso=1` in the manifest URL parameters.